A caterer's new event coordinator has settled in well, and two more hires are planned this year. The caterer asks what can be learned from this one.

Anthropic's Small Business plugin, through its hiring-screener skill, recommends two follow-ups once a hire is settled. The first is feeding the outcome back: noting which criteria in the hiring rubric actually predicted performance and which turned out not to matter. The next hire's rubric improves as a result, and the skill says that effect compounds.

The second is collecting the hire's first-weeks questions into a running list for the owner, because every question a new person had to ask is a gap in the knowledge base. The skill describes a new hire as the best auditor of SOPs (standard operating procedures) the company will ever have, "and only for about a month."